Users of a code-review bot like watching short notes such as "checking the test files next" appear while it works. The interface drew those from `text` blocks on Claude Opus 5. On Claude Fable 5.2 the notes vanish from the screen.

Claude Fable 5.2 returns the text it writes between tool calls as progress-update `thinking` blocks, at most one before each tool call. The `thinking.display` setting brings them back to the interface, with two values to choose from:

- `"updates"`, which is in beta, delivers the progress updates as text while reasoning stays hidden.
- `"summarized"` delivers both.

After setting one in its Messages API requests, the bot renders the non-empty `thinking` blocks that sit between `tool_use` blocks.